To have Claude watch alerts and triage each one right away in a separate Slack thread, a team can give it standing directions that open with `@Claude remember for this channel:`. Claude is told to look for an existing ticket, query data before theorizing, and keep verified findings apart from inferences. Real issues get a likely root cause with links, a tagged owner, and a draft pull request only when the fix is contained. Claude should also state when nothing needs doing and record lessons in a lessons file after every incident. This is the on-call starter instruction from the Claude Tag guide for startups.